When a well-formed request fails with a 400 error right after `{ "type": "wait_20261101", "name": "wait" }` was added to `tools`, two things are worth checking. Is the `model` older than Claude Opus 4.8? Does the organization have HIPAA readiness enabled? Either condition leads to the rejection, and it also applies to requests that carry a `tool_result` with `status: "running"` or a second, later result for the same call. All three elements are parts of async tools on the Claude Messages API, which neither older models nor such organizations can use.